When a design team wants consistent specs, so that reviewers can find what they need whichever designer owns the project, one person's conventions can be passed to everyone. In Claude Cowork, the order of sections, the format of the decision log and the way contradictions are flagged all travel with a skill tailored to include them. Share your customized /design-handoff skill, originally from the Design plugin, with your teammates.